**Surely I have to spell out the output format for Claude? Examples alone won't make it copy my section layout, will they?**

They did in the multi-shot example of the Claude Cookbook guide "Summarization with Claude" (August 2024), whose code calls `claude-sonnet-5-5`. The prompt held three example document–summary pairs and said only to use them for guidance; nothing in it ordered Claude to match their format.

The summary of a new sublease agreement still came back in the same layout as the samples, with sections tagged `<parties involved>`, `<property details>`, `<term and rent>`, `<responsibilities>` and `<special provisions>`. The guide takes this as an illustration of few-shot learning: Claude picked up the pattern from a handful of examples and carried it over to an input it had not been shown a summary for.